**Can I see in the Claude Console which user profile a request used?**

*I'd like to eyeball one request without building a report. Also, my batch jobs don't seem to be listed anywhere in there.*

For the Claude API, open the request on the Console's **Logs** page. If it carried a user profile ID, the `uprof_` value identifying your end customer, that ID appears as **User profile**. The page covers Messages API requests from the last 30 days. Your batch jobs are missing by design: batch requests aren't listed, and neither are Claude Code, Claude Agent SDK or Claude Managed Agents requests.